A security analyst testing add-ons for her colleagues finds a hosted server whose tool descriptions carry concealed commands aimed at Claude. She has disconnected it from her account and drafted a warning for the office chat, but she wants the finding to reach someone beyond her own team.

The server is a remote MCP server, the kind that Claude reaches through a custom connector. MCP stands for Model Context Protocol, the open standard Anthropic created for AI applications to connect to tools and data. Anyone who becomes aware of a malicious MCP server should report it to Anthropic's vulnerability disclosure program. When filing the report, she chooses this value as the Asset:

```
https://github.com/modelcontextprotocol
```